**We have Claude Opus 4.8 and Claude Fable 5 in production. Can either change effort on individual messages, and what unlocks it?**

Neither is on the list. Per-message `effort`, set through a system message's `output_config`, is a beta enabled by `mid-conversation-output-config-2026-07-01` on these models: Claude Opus 5, Opus 5.5, Opus 5.6, Sonnet 5.5, Sonnet 5.6, Haiku 5.5, Fable 5.1, Fable 5.2, Mythos 5.1 and Mythos 5.2. You would need to move to one of those, for instance Claude Opus 5.5 or Claude Fable 5.1.

On the Claude API and on Vertex AI, any organization that sends the header can use it. Claude Platform on AWS has one notable gap: it does not offer per-message `effort` on the Mythos models. Claude Sonnet 5.5 and Haiku 5.5 need thinking on.